**Q: We use Shopify, Klaviyo and HubSpot on top of the usual ad channels. Which platforms does the Supermetrics plugin for Claude actually name as supported?**

All three of yours are named. The Claude marketplace listing for Supermetrics Marketing Analytics says it supports Google Ads, Facebook Ads (Meta Ads), Google Analytics, Instagram, TikTok, YouTube, LinkedIn, Shopify, Google Business Profile, Google Search Console, Amazon Ads, Microsoft Advertising (Bing), Pinterest, Snapchat, Klaviyo, HubSpot and Salesforce. That is 17 named platforms. The listing claims 200+ platforms in total, spanning advertising, analytics, social media, CRM, ecommerce and email marketing, so the named ones are only part of the claimed coverage.